**Q: In Python, `details.fallback_credit_token` is sometimes `None` after a refusal. What do I hand to the SDK then?**

Leave the parameter out. Some refusals on the Claude Messages API carry no fallback credit token (the beta token that discounts a retry on another model), so your code must cope with its absence. The Anthropic Python SDK pattern uses `anthropic.omit`:

```python
client = anthropic.Anthropic()

def send(model, messages, token=None):
    return client.beta.messages.create(
        model=model,
        max_tokens=1024,
        cache_control={"type": "ephemeral"},
        messages=messages,
        fallback_credit_token=token or anthropic.omit,
        betas=["fallback-credit-2026-07-01"],
    )
```

When `token` is empty, `fallback_credit_token` is omitted from the request. One cost warning applies: a retry sent without a token can run server tools again, and those repeated runs can be billed again.